A backend programmer at an online tutoring company must produce, in Python, the signed pass that lets a tutor's Linux client enter a lesson as its host. She isn't sure which fields belong in it.

The pass is a JWT, and the Zoom plugin's troubleshooting guide for the Zoom Video SDK on Linux shows how to build it:

```python
import jwt
import time

payload = {
    "app_key": SDK_KEY,
    "iat": int(time.time()) - 30,
    "exp": int(time.time()) + 7200,
    "tpc": "exact-session-name",  # MUST match sessionName
    "role_type": 1  # 0=participant, 1=host
}
token = jwt.encode(payload, SDK_SECRET, algorithm="HS256")
```

`app_key` holds the SDK key, `iat` is the current time minus 30 seconds, and `exp` is the current time plus 7200 seconds. The `tpc` claim must exactly match the `sessionName` used to join. For the tutor she sets `role_type` to 1, the host; a student joining as a participant gets 0. The token is signed with the SDK secret using HS256.